**Keeping an agent's conversation through a Docker restart**

A hosted agent has to remember its history after its container goes down and comes back. In the Claude Cookbook's "Hosting your agent" notebook from May 22, 2026, a research agent built on the Python Claude Agent SDK passed that test. Following `docker compose restart`, the prompt "Summarize what we have discussed so far." was posted to `/sessions/demo-1/messages`, and `claude-sonnet-4-6` recapped the first question about AI agent trends along with the follow-up on context engineering. The history survived because a volume mount preserved the `/data` directory across the restart.